**Saving again after the organization-cannot-see refusal**

The refusal over a comment that the organization cannot see, on the Security posture page in claude.ai, should not be followed by another save, whether by you or by another member. In some cases the page accepts the repeated save, which can delete the comment without showing it first. Otherwise the page can refuse again: a reload does not end this refusal, and it can apply to every member who can attest, including an Owner. Contact your Anthropic account team.